Sellers on a used-car marketplace paste free-form descriptions, and Claude turns each into a record with make, model and mileage. Once in a long while since the move from Claude Sonnet 5.5 to Claude Opus 5.6, the logs show "unknown stop reason" and the listing stalls.

The unfamiliar value is `schema_enforcement_failed`. Claude Opus 5.6 can return it in the rare case that a response doesn't match the schema, both with structured outputs (schema-shaped JSON replies) and with strict tool use (tools marked `strict: true`). Claude Opus 5.5, 5, 4.8, 4.7, 4.6, 4.5 and 4.1, Claude Sonnet 5.5 and Claude Sonnet 5 don't return it, so older code has no branch for it. On Amazon Bedrock, an error comes back instead of this stop reason.

The developer should update to the latest SDK version, then add a branch that throws the response away and tries again, with a cap on the number of retries.